**Q: What does "set up" actually mean for a Slack channel in Claude Tag? Is it just any channel that exists?**

No. In the Claude Tag API (beta, Claude Enterprise organizations only), a Slack channel or workspace counts as set up when Claude Tag holds a settings record for it. That record is the condition for two things: having an ID in the API, and appearing in the API's lists. A channel can exist in Slack with no record, and in that case it has no Claude Tag ID and List Slack Channels won't show it. If you need a complete inventory of a workspace's channels, get it from Slack, which holds the full list. The Claude Tag API doesn't.